**Q: My understanding is that Kling 3 Pro in QuickDesign is always cheaper than Seedance 2.0 R2V and does roughly the same job. True?**

Neither part is quite right, according to the QuickDesign skill for `@quickdesign/cli`. On price, the skill says Kling 3 Pro is cheaper than Seedance 2.0 R2V (reference-to-video) at most durations, which is not the same as all of them. On capability, it names three gaps. Kling 3 Pro has no reference grammar, meaning prompt tags such as `@Image1` that point at reference images. It has no audio-continuity primitive for carrying a voice from one segment to the next. It also has no native voice generation that matches Seedance quality. The skill therefore treats Kling 3 Pro as a budget alternative for simple loops, b-roll and clips with no spoken script.